**Q: We push a policy to Claude Desktop, but our machines also have Claude Code managed settings. Does Claude Desktop notice when those override what we sent?**

Yes, from Claude Desktop 5.1231.0 onward. Each time Claude Desktop starts Claude Code on the device for a session in the Claude tab or the Code tab, it asks Claude Code whether it applies the managed policy values that Claude Desktop sent. That question is how Claude Desktop detects that Claude Code's own managed settings have replaced your organization's Claude Desktop policy on that computer. This on-device check doesn't cover sessions over SSH or Code sessions in WSL, which have their own checks.